`defaultModelEffort` and `behavesAs` are the two settings that answer an effort change in Claude Desktop v20.24353.0 (2027-01-05) for third-party (3P) deployments. That release made Medium the default effort, often lower than before, for model names that the app can't match to a Claude model, such as gateway aliases. `defaultModelEffort` starts the default model at another level. `behavesAs`, set on the `inferenceModels` entry, lets users pick a level themselves.